The "Thread to PR" starter instruction, from the Claude Tag guide for startups, is a message beginning "@Claude remember for this channel" that sets how Claude handles bugs and small features in a Slack channel. Each one gets its own thread. Claude checks for an existing ticket, reads the related code first, and asks for missing details or a real example instead of guessing. A small, contained change gets a draft pull request summarizing what changed and how it was tested. For anything too big or risky, Claude says why and suggests a ticket. It never merges, since a person reviews and approves.